An infrastructure engineer at a video game studio prefers terminals to console wizards. The studio's character-dialogue tool uses Claude Platform on AWS, and he wants to create the workspace's own encryption key with one command.

Customer-managed encryption keys (CMEK) use an AWS KMS key, and the AWS CLI can create it. Save the key policy you wrote, which grants `aws-external-anthropic.amazonaws.com` access to the key, as `key-policy.json`. Run the command in the AWS account that hosts your organization, replacing `<REGION>` with the key's region, which must match the workspace's:

```bash
aws kms create-key \
  --region <REGION> \
  --description "Anthropic CMEK" \
  --key-usage ENCRYPT_DECRYPT \
  --policy file://key-policy.json
```

From the output, copy `KeyMetadata.Arn`. The person who adds the key in Claude needs that ARN, so pass it along if a teammate handles that part.